**Worked Example: A Three-Step Request Through the JFrog Plugin for Claude Code**

The JFrog plugin for Claude Code can orchestrate a multi-step workflow from one prompt. JFrog's marketplace listing illustrates this with the following request, where `package-name` and `repo-name` are placeholders for real names:

> "Show me available repositories, download package-name from repo-name, and check it for vulnerabilities."

**Before the request.** The user has installed the plugin and authenticated. From that point the user types to Claude Code in ordinary natural language, and relevant requests like this one are routed through JFrog for action.

**Part one: "Show me available repositories."** The opening clause asks for a list of the repositories that are available.

**Part two: "download package-name from repo-name."** The middle clause asks for a particular package from a particular repository. With this plugin, agents consume artifacts through Artifactory, the place where those artifacts are scanned, verified and governed by the organization's security and compliance policies.

**Part three: "check it for vulnerabilities."** The final clause refers back to the downloaded package. Vulnerability scanning is one of the plugin's key artifact capabilities, alongside provenance verification and curation checks.

Each of the three parts is a separate action, yet the user writes them as one sentence. The example reflects an aim that JFrog's listing states for the plugin, which is bringing DevSecOps context (development, security and operations considered together) directly into agents' development process. The listing's other stated aim is simpler administration of the JFrog Platform.